**Re-render triggers: restart, resume, deploy, new template**

A re-render trigger is an event that makes an application build the system prompt or the opening message again for a conversation already under way. Four are worth checking in a Claude API integration: a restart, a resume, a deploy and a new template version. On preserved thinking models such as Claude Fable 5.1, every `thinking` block's `signature` records the `system` prompt and the earlier messages, so a re-render that changes either is an edit that invalidates the thinking blocks after it.